An engineer on a support team has connected an MCP server named `billing` to her agent application. One helper agent only drafts replies and should never touch billing, so she has been listing each billing tool by name and updating the list whenever the server gains a tool.

The `disallowedTools` field of `AgentDefinition`, the subagent configuration type in the TypeScript Agent SDK, ends that upkeep. It is an array of tool names to explicitly disallow for the agent, and it also accepts patterns at the level of an MCP server. Either `mcp__server` or `mcp__server__*` removes every tool from the named server.

```typescript
const drafter: AgentDefinition = {
  description: "Use to draft customer replies",
  prompt: "You draft replies to support tickets.",
  disallowedTools: ["mcp__billing__*"]
};
```

Writing `mcp__billing` has the same effect. To remove every MCP tool from any server, she would use `mcp__*`.